**Q: Was Claude Haiku 3.5 shut off in December 2025? I remember it still answering in January.**

Your memory fits the timeline. December 19, 2025 was the date Anthropic announced the deprecation of Claude Haiku 3.5, and the retirement was a separate, later event. On February 19, 2026, Anthropic retired the model (`claude-3-5-haiku-20241022`), and requests to it on the Claude API began returning an error. At that time it remained available on Amazon Bedrock and Google Cloud. The recommended upgrade was Claude Haiku 4.5, and researchers could request ongoing access through the External Researcher Access Program.